Pasting transcripts in by hand and noting results in a notebook is how one developer compares Claude API settings for a meeting action-item extractor. A small runner script replaces that routine. Each invocation takes one configuration, sends the frozen set of test requests through it, saves every output together with its `response.usage`, and reports two figures: pass rate and cost per task.

Because one invocation covers one configuration, a sweep is just a loop. With the developer's own script and configuration names, it could look like this in a shell:

```bash
for config in baseline cached lower_effort; do
  python run_eval.py "$config"
done
```

All three runs use identical inputs, so their figures can be compared directly. The loop makes real API calls, so its cost is estimated and approved before it starts.